**Q: My multi-turn chat keeps missing the prompt cache and I can't tell what changed between calls. Is there any way to get the API to tell me why?**

There is. Add a `diagnostics` object to your Claude Messages API request and set `previous_message_id` to the `id` (it starts with `msg_`) of your client's previous `/v1/messages` response. The server checks the earlier request's prompt fingerprint against the new one, and when the cached prefix couldn't be reused, the response carries `diagnostics.cache_miss_reason` explaining the divergence. The value can be up to 256 characters.

On the first turn there is nothing to compare yet, so opt in with `null`:

```json
{"diagnostics": {"previous_message_id": null}}
```

On later turns, pass the prior response's id:

```json
{"diagnostics": {"previous_message_id": "msg_..."}}
```